Hours to days per cycle, against weeks to months for the traditional approach: those are the figures Anthropic gives for a software development lifecycle (SDLC) run with agentic coding tools. Three things drive the drop from weeks to hours, namely agent-driven implementation, automated testing and inline documentation, while monitoring feeds straight into rapid iteration. The familiar SDLC stages are not removed in this picture. The comparison appears in Anthropic's 2026 Agentic Coding Trends Report.